`webhook-timestamp` is one of the headers on every Managed Agents webhook delivery, and it records the time of the delivery attempt. Anthropic re-stamps it on each attempt. As a result, a retry does not fail the five-minute freshness check that the SDK's `client.beta.webhooks.unwrap()` applies when it rejects old payloads. The header does not say when the event occurred; the payload's `created_at` field holds that time.